The clinical-trial-protocol skill in anthropics/healthcare adjusts the calculated sample size for dropout, applying the formula per arm:

```
Adjusted N = N / (1 - dropout rate)
Adjusted N per arm = [n_per_arm] / (1 - [dropout]) = [adjusted_n_per_arm]
Total enrollment: [adjusted_n_total]
```

The expected dropout rate is typically 15% and is supported by citing similar trials that show dropout rates. The adjustment accounts for participants lost to follow-up, withdrawals and missing data.